**I'm new to this. I know which feature of our Claude app I want to evaluate, but the repo is huge. Where do I even start reading?**

Find the entry point for that flow: the function, endpoint or script that takes a user input and produces the output you care about. For evaluation purposes, that's "the app." Read enough of it to learn five things:

1. The model it calls.
2. The provider it goes through (the first-party Anthropic API, Claude Platform on AWS, Amazon Bedrock, Vertex AI or Foundry).
3. The system prompt.
4. The tools.
5. The form of the output: text, JSON, a tool trajectory (the sequence of tool calls) or a file.

If you're working with others, agree with them that this entry point is what's under test.